Tomasz, a site reliability engineer, has deployed the component that starts extra Claude Code workers on demand in his company's cluster. His checklist mentions a tunnel from that component to Anthropic, and he has spent an hour trying to work out why it never shows up in the traffic logs.

Nothing is broken. In Claude Code self-hosted environments, which are in public beta on Team and Enterprise plans and off by default, the optional autoscaling orchestrator starts runners, the programs that execute cloud sessions on your hosts. The orchestrator has an optional SCM connector, whose tunnel is a WebSocket connection to `api.anthropic.com`. The SCM connector isn't available, so that tunnel doesn't open.

Tomasz can remove the tunnel from his list of expected connections. He will still see the orchestrator polling Anthropic directly.